After a rebrand, Greg, the IT lead at a marketing agency, imported a configuration file into the company's console with the new company name written into a Claude Desktop key. Employees' apps still received the old name.

The key is one that Claude Desktop on third-party (3P) deployments marks "Set automatically" for the Enterprise Admin Console. The words appear when hovering over the key's Admin Console badge in the configuration reference, and in the key's entry. For these keys Anthropic fills in the value from the organization's own settings, such as its name or its built-in browser settings, each time an app downloads the configuration. A value written for the key in the hosted configuration has no effect, which is why Greg's import changed nothing.

The value to correct is the organization setting that the key is filled from. Apps receive it when they next download the configuration.